**Q: I remember Anthropic's financial services guide to building autonomous AI agents listing three hidden costs of doing things by hand. One's about employees, one's about customers, and one's about compliance. Have I got that right?**

Yes, those are the three. The guide groups them under "the cost of the status quo" and says that running financial services operations manually carries hidden costs that compound each year. The first concerns employees, who are buried in repetitive tasks. The second concerns customers, who leave for better experiences elsewhere. The third is compliance, which the guide says keeps becoming more complex and more expensive. The phrase it uses is "compound annually", so its claim is that these costs build on themselves from one year to the next.